**Ticket triage: three reports filed after a move to Claude Platform on AWS**

**Report A: "Fast mode can't be used since the migration."**
*Resolution: expected behavior.* Fast mode is not available on Claude Platform on AWS. Remove it from the deployment plan for this platform.

**Report B: "We were upgraded to the Custom tier, so the monthly budget alarm can be deleted."**
*Resolution: rejected.* The reporter looked at the Rate limits page in the Claude Console (`platform.claude.com/spending/rate-limits`), which normally shows an organization's usage tier and current limits. On Claude Platform on AWS, and likewise on Claude Models on Google Cloud (Anthropic managed), the page reads **Custom tier** for all organizations regardless of their usage tier. The label is therefore no evidence of an upgrade. The monthly spend caps of the Start, Build and Scale tiers, which bound spending per calendar month, continue to apply on both platforms. How spend is counted and how the cap is raised are platform-specific. The alarm stays.

**Report C: "Someone should pick a tier for us, and our rate limit assumptions need rewriting."**
*Resolution: no action on either point.* Claude API organizations are placed on a usage tier automatically, based on usage history and account standing. One that is new or has limited history may begin in the Evaluation tier, with limits below the standard ones, and organizations can move to higher tiers over time through use of the API. As for the assumptions, the Claude API's documented rate limits also apply to Claude Platform on AWS. What differs on that platform is billing and limit management, so the runbook sections on those two topics are the ones to revise.